# Troubleshooting: the review submission won't go through

**Applies to:** OAuth apps for Sign in with Claude (beta) in the Claude Console. Publishing means sending a tested app to Anthropic for review so that any Claude user can sign in.

**The Console won't let me publish.** Look for unsaved edits on the app's tabs. Publishing stays blocked until they are saved, and then **Submit for review** on the app's page starts the dialog.

**The review can't be sent from my workspace.** Switch to the organization's default workspace, the only one from which the Console sends reviews. If that workspace is in the EU, the Console can't send the app at all, so contact Anthropic support.

**The app is a confidential client.** This type has a back end, and it needs client authentication (a client secret or a signed JWT) in place before publishing.

**The homepage is on a hosting provider's shared domain.** That doesn't qualify. Move it to a domain that you own and whose DNS records you can edit. DNS access isn't needed when your organization has already proven the domain.

**The domain doesn't read Proven after I click Check.** Confirm that the TXT record from **Prove your domain** was added where the domain's DNS is managed. A DNS change can take up to 48 hours to take effect. Once it reads **Proven**, click **Continue**, handle **Include your connectors** and the terms checkbox if they appear, and submit.

**The flow doesn't match these steps.** Publishing also differs for apps that offer Linked billing, for organization-only apps, which need no review, and for organizations with invoiced billing, whose apps go live on publishing.